`traces.endpoint_url`, a setting of `anthropic_telemetry_destination` in the Anthropic Terraform provider, is the full URL of a collector's traces endpoint. It is meant for a collector that takes traces on a path other than `/v1/traces`. The API posts traces to it exactly as given and appends nothing. The rules of the destination's top-level `endpoint_url` apply, such as `https` and a hostname instead of an IP address, except that any path is allowed. It must have the same scheme, host, and port as the destination's `endpoint_url` and is at most 2,048 characters.